Loops over Claude message threads (beta, header `message-threads-2026-08-12`) often append every response to a local history and replay only when a continue request returns 404 `thread_not_found`. That pattern is not enough once a schema or strict tools are involved. A response that failed its schema might not be stored by the Messages API, and it should not stay in the local history either. Drop it as soon as it arrives and open a new thread without it. The triggers for this branch are a stream `error` event and the stop reason `schema_enforcement_failed`.